**Comparison: Two Naming Patterns in the Tools of S&P - Deterministic Retrieval**

All 22 tools listed for S&P - Deterministic Retrieval, the Claude marketplace plugin for S&P Global data, share the prefix `get_`. Their endings divide them into a large group and a small one.

**The majority pattern.** Seventeen names end in `_from_identifiers`. Both security-identifier tools follow it: `get_cusip_from_identifiers` and `get_isin_from_identifiers`. So do the three earnings tools, which are `get_earnings_from_identifiers`, `get_latest_earnings_from_identifiers` and `get_next_earnings_from_identifiers`. Among the merger and transaction tools, `get_mergers_from_identifiers` is the one name of this type.

**The exceptions.** Five names end in some other way:

- `get_latest`
- `get_n_quarters_ago`
- `get_transcript_from_key_dev_id`
- `get_merger_info_from_transaction_id`
- `get_advisors_for_company_in_transactions`

**How the split falls across subjects.** The security-identifier pair is uniform, with two of two names in the majority pattern. The earnings and transcript group is three to one, because `get_transcript_from_key_dev_id` completes that set of four. The merger and transaction group leans the other way, with two of its three tools, `get_merger_info_from_transaction_id` and `get_advisors_for_company_in_transactions`, among the exceptions.

**Names that are easy to confuse.** `get_latest` and `get_latest_earnings_from_identifiers` are distinct entries in the plugin's tool list, although one name begins with the other. Likewise, `get_mergers_from_identifiers` uses the plural "mergers", while `get_merger_info_from_transaction_id` uses the singular.